**`approle` for three install types, `token_file` for other logins**

`approle` is the HashiCorp Vault login that a self-hosted Claude Managed Agents server uses under Docker Compose, directly on a host, or through the server Helm chart. It needs a role ID and a file that holds the secret ID. `token_file` covers every Vault login method that is neither `approle` nor `kubernetes`. In that setup Vault Agent runs beside the server and writes its token to the configured path, for example `/run/vault/token`. A `secret_store` block takes exactly one login method.